A volunteer who runs a community chat group is bridging it to Claude Code. He has been gluing the sender's name and conversation number onto the front of every message, which mixes routing details with what people actually said.

He is building a Claude Code channel, an MCP server that pushes events into a session (research preview; Team and Enterprise organizations must enable channels explicitly). Its `notifications/claude/channel` event already separates these things. Claude receives the `content` string as the body of a `<channel>` tag, and each entry in `meta` becomes an attribute on that tag. Attributes are meant for routing context such as chat ID, sender name, or alert severity. With `content: 'Is the meetup still on?'` and `meta: { chat_id: '42', sender: 'dana' }`, a server named `webhook` produces:

```text
<channel source="webhook" chat_id="42" sender="dana">
Is the meetup still on?
</channel>
```